Four possible exposures share the same opening action on a Claude Enterprise research preview MCP tunnel that shows a **Beta token** or the "Use connect tokens for this tunnel" banner: an Owner's account, a host, a cluster, or a Tunnels API key. In any of them, all active Tunnels API keys are revoked, not just a suspect one. An Owner or Primary Owner does this by opening the **Tunnels** page and choosing **Manage keys** under **Tunnels API**.